Sofia's frontend project depends on a design system that lives in a neighboring folder, with its own `CLAUDE.md` instruction file. She adds that folder to her Claude Code session, yet she still pastes the design rules into her prompts because they don't seem to be picked up.

Adding the folder is only half of what is required. Claude Code 2.1.20, released January 27, 2026, added support for loading `CLAUDE.md` files from additional directories specified with the `--add-dir` flag, but only when an environment variable is set:

```bash
export CLAUDE_CODE_ADDITIONAL_DIRECTORIES_CLAUDE_MD=1
claude --add-dir ../design-system
```

With `CLAUDE_CODE_ADDITIONAL_DIRECTORIES_CLAUDE_MD=1` in place and the directory passed through `--add-dir`, Claude Code loads the design system's `CLAUDE.md`, and Sofia can stop pasting.